At a small biotech company, a medicinal chemist is scoping a program that will run from picking a target to thinking about where trials might be held. He asks which parts of that path his team's assistant can look up.

The `start` skill in Anthropic's bio-research plugin (repository anthropics/knowledge-work-plugins) groups the relevant MCP servers, meaning the plugin's data sources and tools, under "Drug Discovery & Clinical". The group has four members. `~~chemical database` is a bioactive compound database. `~~drug target database` is a drug target discovery platform. ClinicalTrials.gov is the clinical trial registry. `~~clinical data platform` provides clinical trial site ranking and platform help. Names that start with `~~` are placeholders for tools. The skill tells Claude to report which of these servers are connected and which are not yet set up.